**Q: I created a Claude Managed Agents agent and never touched `inference_geo`. I figured that means it's always on global routing. Right?**

Not necessarily. An agent whose model configuration has no `inference_geo` pin follows the workspace's default inference geo on each model request. If that default is `"us"`, the unpinned agent's inference runs on US-based infrastructure. If it is `"global"`, inference may run in any available geography.

To make the agent independent of the workspace default, pin `inference_geo` in its model configuration, or override it at session creation.

Separately, Managed Agents respects the workspace geo configured in the Claude Console. That setting governs where data is stored at rest and where endpoint processing occurs.